# Case study: a weekly report and a migration in the same Agent Skill

An operations group wanted one Agent Skill, a set of `SKILL.md` instructions that Claude reads when they are relevant, to cover two chores. They had to decide each chore's *degree of freedom*, meaning how specific the instructions are. The rule they applied was to match specificity to how fragile and how variable the task is.

To reason about it, they pictured Claude as a robot exploring a path. On a narrow bridge with cliffs on both sides, a single safe way forward exists, which calls for low freedom. In an open field with no hazards, many routes succeed, which calls for high freedom.

**The report.** The group had a preferred pattern, tolerated some variation, and let configuration affect the result. Those conditions point to medium freedom, written as pseudocode or a script with parameters:

````markdown
## Generate report

Use this template and customize as needed:

```python
def generate_report(data, format="markdown", include_charts=True):
    # Process data
    # Generate output in specified format
    # Optionally include visualizations
```
````

**The migration.** This chore was the bridge. The operation was fragile and error-prone, consistency was critical, and a specific sequence had to be followed. Low freedom fits such work: one specific script with few or no parameters, exact instructions and explicit guardrails.

````markdown
## Database migration

Run exactly this script:

```bash
python scripts/migrate.py --verify --backup
```

Do not modify the command or add additional flags.
````

The two passages differ most in their verbs. One invites Claude to "customize as needed", while the other says "Run exactly this script" and forbids changes to the command.